**Four mistaken beliefs about tool calls that go quiet on self-hosted sandboxes**

These corrections concern Claude Managed Agents, a beta feature (header `managed-agents-2026-04-01`), when sessions run on self-hosted sandboxes. There, a worker that you operate claims session work from an environment's queue and handles tool calls. A wrapped MCP server is one that the worker reaches through an MCP client.

*Belief 1: an `idle` session with stop reason `requires_action` means nothing serves the custom tool.* That is only one of two explanations after a custom tool call. The other is that the call is waiting for your tool confirmation, and from the outside the two cases look identical. Rule out a pending confirmation before you go looking for a missing handler.

*Belief 2: a hung MCP call fails right away.* With no timeout on the MCP client, the call stays open until a backstop fires. Only at that moment does an error tool result exist for the call. Before then, the hang yields none.

*Belief 3: the worker's tool call limit is the backstop in every language.* It is the backstop in Python and in Go, where it fires after 325 seconds. TypeScript works differently: the MCP SDK's default request timeout ends the call after about a minute.

*Belief 4: Go and Python need separate numbers in a runbook.* They do not. Both SDKs rely on the same mechanism, the worker's tool call limit, and both reach it at 325 seconds. TypeScript is the language that needs its own line, because its limit comes from the MCP SDK and is far shorter.